Suppose an agent needs an operation that no built-in tool covers, such as a weather lookup that your own code performs. Your application can carry out the operation and hand the outcome to Claude, which continues its work from there. Claude Managed Agents, currently in beta, calls these user-defined operations custom tools. If the operation you want is already offered by an MCP server, the feature to use is the MCP connector, not a custom tool.